Deciding which plugins may record first-party analytics in Claude Code comes down to who is calling. Built-in plugins, the engine and official plugins get their rows and marks through, while other callers are turned away, and an error thrown during the check also counts as a refusal. One exception ignores the caller entirely: a `telemetry.log` whose destination is `collector`, the operator's configured telemetry collector, is allowed onward from anyone. The component enforcing these rules is the gate that the `telemetry` mod, a plugin shipped inside Claude Code, places on `telemetry.*`.